An operations coordinator at a logistics firm has an app idea but assumes that without a developer friend or any coding background she cannot even start. The case of Kostiantyn Vlasenko, profiled by Anthropic on May 1, 2026, shows one person who began from that same position.

Vlasenko is a Kyiv-based project manager at Mythical Games with a decade of experience. He had never shipped a line of code until February 2026, when he decided to build a project for the Built With Opus 4.6 Claude Code Hackathon. That project became Respiro, an iOS stress management app. He built it with Claude Code, Anthropic's coding product, with no team and no programming experience. His reasoning, in his words: "I'm familiar with how my team members write code using Claude. Why can't I do it too?"